A podcast-editing service holds a letter in which Anthropic approves its rules for deciding which client networks qualify for no-retention handling. A developer has applied the rules in a notebook and kept nothing but a yes/no column.

On Claude Platform, criteria approved in writing are a valid way to check end customers (the service's own customers) for zero data retention (ZDR) on the covered models, but that column is too thin. The developer applies the criteria to each network and records the criteria, the date and the result. When marking networks that meet the criteria, the developer sets the type to `policy`. Networks that miss them also get checked against Anthropic's eligibility list. A platform without approved criteria gets the list instead. Either route still requires a direct agreement with the network.